**Sorting Preserved-Thinking Breaks by Severity**

On Claude models with preserved thinking, including Claude Fable 5.1, Claude Fable 5.2 and Claude Haiku 5.5, the `signature` on a `thinking` block records the `system` prompt, the `tools` and the messages that came before it. The Claude API compares that prefix with what the client sends back, and a mismatch either fails the request or, when the client opts into `drop_block`, discards the reasoning. Causes of such breaks belong to five tiers: 0 is fine and is no edit at all, 1 is accidental, 2 is fixable, 3 is recurring, and 4 means stop.

The dividing line runs between 2 and 3. Anything in tiers 0 through 2 is settled once, after which the harness stops breaking. Tiers 3 and 4 charge their cost again in each conversation that reaches them, which is the reason to measure them before choosing a response.

An accidental break looks like a system prompt rendered afresh with a date, a counter or live state, or like drift from passing messages through an SDK or the application's domain model and back. The product needs none of this, so the edit is removed.

Recurring breaks come from managing context on the client: compaction that keeps the tail of the conversation, rolling truncation, a pinned document rewritten on each turn, and background compaction, in which a second request writes the summary while the session carries on and the summary is swapped in afterward.

The top tier has no workaround. It covers prefix surgery done to save cost (snipping, pruning old tool results, removing content after a cache breakpoint), a missing predecessor, and an unrecorded strip-and-retry. A team must stop these practices, though a secret, personal data or injected text should still come out of the history.